**Review flagged agent** in the email and the **Risk detection** page are the two starting points for investigating a flagged agent in Claude Managed Agents. From the email, an administrator clicks **Review flagged agent**. On the page, the administrator selects the risk instead. Either action opens the agent's findings, which are grouped by session and can be expanded for detail.